# Three checks before the Owner clicks Add

A connector that uses **Tunnel OAuth configuration** in Claude Enterprise stores the OAuth values for an MCP server behind an MCP tunnel, and it stores them permanently. Fixing a wrong value takes removing the connector and adding it again, and each removal makes every member connect again.

**1. Check the token URL in two halves.** The host is normally the tunnel hostname of the authorization server's route. The path comes from that server's metadata with no changes. Together they give a value like `https://auth.abc123.tunnel.anthropic.com/oauth/token`. If someone proposes a public URL for the token or registration field, confirm that it uses `https://`, that Claude can reach it, and that its scheme, host, and port match **Authorization endpoint**. Nothing else is accepted, because these URLs receive the token exchange and the client credentials.

**2. Check the scopes if you use dynamic client registration.** Claude registers whatever scopes the MCP server's `401` response names. When it names none, Claude turns to `scopes_supported` in the protected-resource document. Each entry in **Requested scopes** must appear in the set that applies. If one doesn't, use your own OAuth client.

**3. Check the path through the dialog.**

* Any earlier connector for this server has been removed.
* The Owner is adding a custom connector in claude.ai at **Organization settings > Connectors**, with type **Web** if the dialog asks.
* The connector URL is the MCP server's tunnel hostname plus its path, such as `https://docs.abc123.tunnel.anthropic.com/mcp`.
* **Sign-in method** is OAuth.
* **Tunnel OAuth configuration** is on under **OAuth client**. Open **Advanced** first if the dialog has it.